**Discounting an idle the client brought about**

Some idles say more about the client than about the agent. In Claude Managed Agents (beta), when the client's own request causes an idle, it first asks whether a dynamic workflow run has ended since the last idle it counted. If none has, this idle gets ordinary treatment. If one has, the client passes over this idle and waits for the next. Interrupts tighten that further, because afterward an idle counts only once the client has sent its next `user.message` or `user.define_outcome`.